A week after launch, a marketing operations lead hears the same complaint from several colleagues: Claude gives generic answers and doesn't seem to know anything about their campaign files or team conversations. Most of them, it turns out, never linked their accounts.

The missing step is connector authentication. Connectors give Claude access to tools such as Google Drive and Slack, and until users authenticate them, Claude can't reach the tools and data their work depends on.

Anthropic advises rollout owners not to leave this step to chance and to plan a connector authentication moment instead. Two suggested formats are a 10-minute calendar hold on launch day and a rotation of teammates who are available for setup assistance. The marketing lead can staff a rotation now, and put the 10-minute hold on the calendar for the next department's launch day.